**Searching inside a big response without scrolling through it**

When a Claude API response is too large to scan, it helps to collapse the parts that don't matter and search for the one that does. The `ant` CLI has a terminal view for this: press `/` to search, use the arrow keys to open and close nodes, and press `q` to exit. It is called the interactive explorer. List and retrieve commands open it by default on a terminal, and `--format explore` requests it explicitly:

```bash
ant models list --format explore
```